A contractor joins a real estate listings company to tune an agent that writes property descriptions. The lead engineer has two workspaces, one for experiments and one for the live pricing agent, both inside a single Google Cloud project. He plans to grant the contractor a role that opens only the experimental one.

That plan fails on Claude Models on Google Cloud (Anthropic managed), where Claude Managed Agents is in beta and Google Cloud IAM controls access. An IAM role there covers every workspace in the project it belongs to. It cannot be relied on to confine someone to one workspace, so the contractor's role would reach the pricing workspace as well.

The boundary that works is the project. The engineer should put the experimental workload in a Google Cloud project of its own, keep the pricing agent and its vaults of credentials in another, and grant the role only in the first.